**How to write the webhook handler for a self-hosted Managed Agents worker in Python**

This handler wakes a worker for a Claude Managed Agents self-hosted sandbox, an environment where tools run on your own infrastructure. It uses the async client and the `client.beta` namespace of the Python SDK.

Begin with credentials. The client authenticates with the environment key, which you generate in the Console on the environment's page. Read it from `ANTHROPIC_ENVIRONMENT_KEY` and pass it as `auth_token`. Read the environment ID from `ANTHROPIC_ENVIRONMENT_ID`. Also set `ANTHROPIC_WEBHOOK_SIGNING_KEY` in the process environment, where the client picks it up for `webhooks.unwrap()`.

```python
import asyncio
import os
import anthropic

environment_key = os.environ["ANTHROPIC_ENVIRONMENT_KEY"]
environment_id = os.environ["ANTHROPIC_ENVIRONMENT_ID"]
client = anthropic.AsyncAnthropic(auth_token=environment_key)


async def handle(raw: bytes, headers: dict[str, str]) -> dict:
    event = client.beta.webhooks.unwrap(raw.decode(), headers=headers)
    if event.data.type != "session.status_run_started":
        return {"status": "ignored"}
    asyncio.create_task(drain())
    return {"status": "accepted"}
```

The first line of `handle` verifies the delivery and parses it into an event, given the decoded raw body and the request headers. Next comes a filter on `event.data.type`: only `"session.status_run_started"` triggers work, and any other event is answered and ignored.

`drain()` stands for your coroutine that polls the work queue until it is empty and hands each claimed item to `handle_item()`. The handler schedules it with `asyncio.create_task(drain())` and returns without waiting. If your web framework may garbage-collect the task, hold a reference to it. Keep the process running until the drain is done.